A client's finance director reads to the bottom of an infringement analysis looking for a yes or no, and finds none. He asks counsel whether the ending was cut off.

It was written that way on purpose. The `/claim-chart` skill in Anthropic's claude-for-legal repository (Litigation Counsel plugin) requires a conclusion line that reads "This skill does not conclude." The line then sorts the elements, the items a claim requires, into three lists: those mapped or supported, those needing evidence or in a gap state, and those that are construction-dependent (patent charts) or disputed (civil charts). It ends by saying attorney judgment is required. The skill adds a verification requirement: every pin cite, case, column/line reference and deposition page:line must be verified against the underlying document it cites.